**Q: When Claude kicked off a sign-in to an MCP server, I used to get an extra question back in Claude Code after the browser step. That's gone again now, isn't it?**

Yes. The second question arrived in Claude Code 2.1.353 and lasted one version. Claude Code 2.1.354 changed MCP sign-ins that Claude starts so that they finish from your browser again, without that second question in Claude Code. The change is specific to sign-ins that Claude itself starts. If you still see the follow-up question on such a sign-in, check whether you are running 2.1.353, the version that added it.